**Setting a $500.00 monthly limit on approval**

An admin whose organization is billed in USD and who wants to grant a member $500.00 per month has to express that sum in cents and send it as a string. The result is `"50000"`; the value `"500"` would mean $5.00. On the Claude API's Approve Spend Limit Increase Request endpoint, which approves a pending request, the body becomes:

```json
{"amount": "50000", "period": "monthly"}
```

The field holding the minor-unit string is `amount`.